**Does using the Files API change how much memory my workflow-heavy server needs? We already sized it once and I'd rather not redo it.**

It adds 1 GiB per server. For a self-hosted Claude Managed Agents server whose dynamic workflow runs (a beta feature in which an agent's script starts many agents in the background) often approach 128 agents at once, the recommendation is 4 vCPUs and 8 GiB of memory. With the Files API in use, memory goes to 9 GiB, while the CPU figure remains 4 vCPUs. The 128 threshold assumes the default `scheduler.max_concurrent_turns`. On Kubernetes, raise `limits.memory` under `server.resources` in the server values file. On Docker Compose, give the host the extra memory.